**Q: First day with this! I've got `$session->id` from Claude Managed Agents and a job for the agent. What payload do I send from PHP, and where does the answer show up?**

Work is handed to a session as an event. Call the Anthropic PHP SDK's beta method `events->send()` with the session ID and an `events` list. Give the event the `type` `user.message`, and make its `content` a list of blocks, each with its own `type`:

```php
$client->beta->sessions->events->send(
    $session->id,
    events: [
        [
            'type' => 'user.message',
            'content' => [['type' => 'text', 'text' => 'Review the auth module']],
        ],
    ],
);
```

The agent's reply text comes on the session event stream as `agent.message` events. Open that stream with `streamStream()` before you send, since it only delivers events that occur after it opens.